**I heard Claude's Bio Research plugin is just one database connector. True?**

No. The Bio Research plugin for Claude is a bundle: it consolidates 10 MCP server integrations and 6 analysis skills into a single package for life science researchers. The MCP (Model Context Protocol) server integrations are the connections between Claude and outside tools and data, while the skills are packaged analysis capabilities. Across the whole package, the plugin's listing describes searching PubMed and preprint servers, exploring drug target databases, browsing clinical trial registries, running quality control on single-cell RNA-seq data and launching nf-core pipelines. A researcher adds the one plugin and gets all 10 integrations and all 6 skills together.